**Q: If a skill in Anthropic's small-business plugin needs my books, does it demand one specific accounting product?**

It does not. Under the plugin's connector-neutrality rule, "Gating is by category, never by vendor." A gate here is the connection requirement that a skill checks for. A skill that needs accounting data states the requirement as "a ledger (MYOB, NetSuite, QuickBooks, Xero, or Zoho Books)," and any one of those five opens the gate. An owner on Zoho Books meets the requirement just as an owner on NetSuite does. The router, which picks the right skill from an owner's plain-English request, has a connector map written the same way, by category.